A purchasing agent has offers from several suppliers for a casting and asks to see them side by side. The reply she gets is brief, and she wants to know what its lines stand for, since output against plan has no meaning for a sourcing choice.

Claude for Manufacturing treats the supplier bid comparison as a report read on a page, so when the full page was written somewhere she can open, the reply is a short summary of about 150 words. Its shared reply rules map the summary's items onto sourcing. The headline is the provisional recommendation and its main tradeoff. The exceptions are the requirements still open before an award. The decision waiting is the next-step question. The summary ends with the URL or file path of the full page, where the tables are.